**Strip-and-retry: two rules and one obligation**

Strip-and-retry is the recovery used when the Claude API answers 400 because a replayed thinking block fails the preserved-thinking check on a model such as Opus 5.5 or Claude Fable 5.2. The default rule removes thinking from the rejected block to the end of the history. The exception removes every thinking block, and it applies when the history includes `role: "system"` messages or two consecutive messages with the same role. In both cases the client must persist the strip, so that later requests carry the stripped history and never the refused blocks.